**Q: Since async tools run calls in the background, I figure time limits no longer apply in Claude Managed Agents and a tool can run as long as it likes. True?**

No. Enabling async tools (beta) changes who waits for a result: a short script written by the agent waits, so the agent can carry on with the conversation. It doesn't lift the limits on the calls themselves. Each tool call in the session keeps its time limit. The exception is calls that run as MCP Tasks. For every other call, plan around the call's time limit even though the agent is free to respond to messages or start more scripts while that call runs.